If the toolbar or controls vanish from a meeting built with the Zoom Meeting SDK for web, the host page's stylesheet is one place to look. Styles should be scoped to the app, and a rule such as `* { margin: 0; }` should be left out. According to the Meeting SDK troubleshooting guide in the partner-built Zoom plugin for Claude, the possible cause of this symptom is a global CSS reset.